Tomasz adds a video library to his Next.js portfolio site for client consultations, and the page runs into trouble as soon as the server tries to render it. His only change was an import line at the top of a file.

The framework reference in the Zoom plugin, a partner-built Claude plugin in Anthropic's knowledge-work-plugins repository, marks this as critical: the Zoom Video SDK for web uses WebAssembly and must run client-side only. Importing `@zoom/videosdk` at the top level causes server-side rendering (SSR) issues in Next.js. It offers two fixes, the `'use client'` directive or a dynamic import with SSR turned off:

```tsx
// WRONG: importing at top level causes SSR issues
import ZoomVideo from '@zoom/videosdk';

// CORRECT: use the directive
'use client';

// Or use dynamic import
const ZoomVideo = dynamic(() => import('@zoom/videosdk'), { ssr: false });
```